**How quickly skill-creator can produce a working skill**

The skill-creator skill, a helper for building and iterating on Claude skills, can take an author to a built and tested functional skill in a single sitting, often in 15-30 minutes. That estimate is Anthropic's, given in its Complete Guide to Building Skills for Claude, and it comes with two conditions: the author has an MCP (Model Context Protocol) server and knows their top 2-3 workflows.